**Retiring a hand-typed logbook of sign-offs**

"Who, what, when, until when": a developer of a laundromat machine-booking app types those four columns into a text file after every security sign-off in claude.ai. He wonders whether the typing duplicates something already stored.

For the latest sign-off, it does. The Security posture page records attestations, statements of how an organization stands on a security control. Next to the value (Completed, Accepted risk, or Failed), Anthropic stores fields for the control, when the attestation was made, any end date, and the account of the person who attested. For an automatic or information-only control, the fields in some cases also hold a copy of the control's current value, taken when the person attested.

Two limits affect his file: that copy is not always present, and the fields are replaced when someone attests again, unless the save is refused.